**roadmap-update: Follow Up**

The roadmap-update skill in Anthropic's Product Management plugin ends with a step called "Follow Up". After generating the roadmap, Claude is told to offer to format it for a specific audience: executive summary, engineering detail or customer-facing. It is also to offer to draft communication about the roadmap changes. A third offer, to update ticket statuses, applies only if a project management tool is connected.